**The `/big-bets` command in Claude Code: plan availability**

`/big-bets` is a Claude Code command whose availability depends on the Claude subscription plan of the signed-in claude.ai account. It is available on Max and on Ultra. On the Team plan, it is available on Premium seats. It is not available on Pro, and it is not available on Enterprise either.

```
/big-bets
```